Kwame leads enablement at a marketing agency. For a quarterly review he wants two tables about the agency's Anthropic organization: activity around the reusable capabilities his team set up, and activity around the work products that staff make. A backend developer will fetch the data in Rust.

Those tables map to skills analytics and artifacts analytics, both beta resources in the Anthropic Rust SDK:

- `client.beta().organization().analytics().skills().list(SkillListParams)` sends `GET /v1/organizations/analytics/skills` and returns `Page<BetaAnalyticsSkillActivity>`.
- `client.beta().organization().analytics().artifacts().list(ArtifactListParams)` sends `GET /v1/organizations/analytics/artifacts` and returns `Page<BetaAnalyticsArtifactActivity>`.

Each type is the result of awaiting the call. The developer should not confuse the first with `client.skills().list(...)`, which sends `GET /v1/skills` and returns `Page<Skill>`, the skills themselves.